**Briefing: what to check before adding or moving ad budget**

Several rules in the diagnostics reference of the ad-manager skill, in Anthropic's Small Business plugin, bear on whether more money will help a campaign.

*The audience may be used up.* When spend and cost per result climb together, the audience is running out, and extra budget buys worse results instead of more of the same. The reference describes this as "the most common misread in the whole discipline." Frequency, the number of times the average person saw an ad, offers a related check, because a figure above 3-4 in a month means the audience is exhausted.

*The channel may simply cost more.* A slow rise in cost per result alongside steady results is a different pattern. It usually reflects auction pressure from competitors bidding more, not a broken campaign, and the reference treats it as "a pricing conversation, not an optimization one."

*The account may depend on one campaign.* Work out what share of results comes from the top campaign. A share above 70% makes the account fragile, because a single policy flag or audience burnout takes the whole thing down.

*The comparison may be premature.* Budget should shift between campaigns only after both have run for 30 days, and a brand-new campaign needs 7 days at minimum before any judgment, to allow for the platform's learning period. Short of those minimums, the skill has Claude say that the data cannot support a call yet, report how it looks so far, and list what it would want before any change.